**`img-src data:` and what the policy guards against**

`img-src data:` is the last directive of the `Content-Security-Policy` meta tag carried by hand-written eval and hillclimb pages in the `claude-api` skill's tooling. Because of it, images are inlined as `data:` URIs. The whole policy reads:

```
default-src 'none'; script-src 'unsafe-inline'; style-src 'unsafe-inline'; img-src data:
```

Its job reaches past the code the author wrote. It exists so that content embedded in the page, such as model output, cannot load anything from the network either.